# Decision guide: which request to type into the Multi-Agent Research System

This guide covers the Multi-Agent Research System, a Claude Agent SDK demo written in Python (`research-agent` in the `anthropics/claude-agent-sdk-demos` repository). The demo fits a person who wants a topic researched by coordinated, specialized subagents and delivered as a comprehensive PDF report that includes data visualizations. It accepts plain-language queries, and it also offers five slash commands, which are requests that begin with `/` and name a kind of job.

**You have a subject and want focused research on it.** Type `/research <topic>`. Any topic is allowed.

**You want to study a company or a product.** Choose `/competitive-analysis <company>`, for example `/competitive-analysis Tesla`.

**Your interest is the direction of a whole industry.** `/market-trends <industry>` researches industry trends, as in `/market-trends artificial intelligence`.

**Someone made a statement and you want it checked.** Pass it to `/fact-check <claim>`, which verifies claims and statements.

**Research already exists and you want an overview.** Enter `/summarize`. It summarizes all current research findings and is the only one of the five commands listed without an argument.

**You would rather ask in your own words.** Skip the slash and write a sentence. "What are current trends in renewable energy?" and "Research quantum computing developments" are both example queries for the demo.

In the four commands that take an argument, the word in angle brackets is a placeholder. Replace it with your own topic, company, industry or claim.